The founder of a two-person houseplant-diagnosis app finds a policy in his AWS account that he doesn't remember writing: `ManagedAccountResourceControlPolicy`. He wonders whether it matters now that he wants Claude safety data stored in his own S3 bucket.

It does. He opened the account with **Sign up for AWS (new)**, which places it in an AWS organization whose policies AWS manages. This policy is a resource control policy (RCP), and its statement `DenyAnyoneOutsideMyOrgAndAWS` denies principals outside the organization. With customer-owned storage for Enterprise Frontier Safeguards (EFS, in beta), Anthropic assumes IAM roles from its own account, `804820989669`, so the step that adds a policy exception for that account applies to him.

He shouldn't start editing right away. Before trying to change the policy, he should read "Managed policies for your organization" in AWS's documentation.